A wedding photographer once paid for a contract check that came back with a warning on nearly every paragraph. He could not tell which ones mattered and stopped reading halfway down.

The contract-review skill in Anthropic's Small Business plugin is written to avoid that result. Its gotchas file, a reference of edge cases, tells Claude to reserve red flags, the most serious warnings in a summary, for genuinely non-standard terms. When a clause is boilerplate (standard, routine wording) and also fair, Claude is told to omit it.

The reasoning is that over-flagging trains the user to ignore the summary. The file puts it this way: "If everything is a red flag, nothing is." For the photographer, a review that follows the skill leaves out fair, ordinary clauses, so the red flags that remain point at unusual terms.